# Code review checklist: exact strings in the Claude beta organization Analytics API

A client for the Claude platform's beta organization Analytics API depends on literal values. A reviewer can check each of the following.

- [ ] **Slack usage is spelled for the right type.** In `BetaAnalyticsUsageCostProductFilter`, Claude Tag, the Claude product in Slack, is `claude_tag` with an underscore. The separate `BetaAnalyticsProductFilter` type spells it `claude-tag`.
- [ ] **Science totals allow for plugin use.** The value `science` means Claude Science, but use of the Claude Science plugin in chat and Cowork can be reported under `chat`, `cowork` or `chat_cowork_unified` instead.
- [ ] **All five token types are handled.** `BetaAnalyticsTokenType` consists of `"uncached_input_tokens"`, `"cache_read_input_tokens"`, `"cache_creation.ephemeral_5m_input_tokens"`, `"cache_creation.ephemeral_1h_input_tokens"` and `"output_tokens"`.
- [ ] **Bucket widths match the defined set.** The values of `BetaAnalyticsTimeBucketWidth` are `"1m"`, `"1h"` and `"1d"`.
- [ ] **Speed has two cases.** `BetaAnalyticsSpeed` is either `"standard"` or `"fast"`.
- [ ] **Inference geography is lowercase.** `BetaAnalyticsUsageCostInferenceGeo` is either `"us"` or `"global"`.
- [ ] **Sort order is abbreviated.** `BetaAnalyticsUsageCostSortOrder` takes `"asc"` or `"desc"`.
- [ ] **User fields have the right names.** `BetaAnalyticsUser`, the object for a user in the organization, has `type`, `id` and `email_address`. The `type` is always `"user"`, and the `id` is a tagged identifier such as `user_...`.